**A coordinator's agent list and permission changes**

A coordinator, in Claude Managed Agents on Amazon Bedrock (beta), is a multiagent setup that lists other agents. Changing the permission policy of a listed agent, for example to `always_ask` so that calls wait for approval, has no effect on the coordinator's new sessions at first. Those sessions get the change only after the coordinator itself is updated to name the agent's new version.